A heat-treat shop sent a price, then sent a corrected version, and a sourcing coordinator needs to tell the two apart without losing the link between them. The shop also has no entry in her vendor list.

The supplier bid record in the claude-for-manufacturing plugin's supplier-bid contract covers both problems. Each bid carries a required `bid_ref` of this form:

```
<event_ref>/<supplier_id>/<n>
```

The `event_ref` identifies the sourcing event, for example `SRC-2026-10-14-PN-4471-B-BO`. The number `n` increments when a supplier restates, so the corrected reply gets a new `bid_ref`. The optional `supersedes` field then holds the `bid_ref` that the restatement replaces.

For identity, `supplier_id` is the vendor record ID. A supplier with no such ID is recorded as `unlisted`, with the name as the supplier wrote it.